**If I shut down Claude Code's background supervisor, do all my running sessions necessarily go down with it? And how do I start it again?**

They stop by default, but you can keep them. The supervisor is the process that hosts background sessions for agent view, a research preview feature. `claude daemon stop --any` stops the supervisor and the background sessions it hosts. Adding `--keep-workers` leaves those sessions running so that the next supervisor can reconnect to them:

```bash
claude daemon stop --any
claude daemon stop --any --keep-workers
```

To get a supervisor back, run `claude agents` or `claude --bg`. The next use of either command starts a fresh one.